A remote backend for Terraform state is the second prerequisite listed by the Claude Gateway Terraform (Cloud Run) example in anthropics/claude-code, and it applies to shared use. The example warns: "State holds secrets — never commit it." A backend keeps state shared, locked and out of git, and the example shows one on Google Cloud Storage:

```hcl
# backend.tf
terraform {
  backend "gcs" {
    bucket = "<your-tf-state-bucket>"
    prefix = "claude-gateway/cloudrun"
  }
}
```